An empty sandbox does not prove that an eval's expected answers are hidden. A model being evaluated through the Claude API could also find them in a checked-out repository, in old commit history, or in a grader prompt visible to it. Once that model has search, answers posted publicly online are within reach too, which puts the open web on the list of places where ground truth must not be reachable.